**Sender checks for `thread_not_found`**

`thread_not_found` has several causes that depend on who sends the continue request of a message thread (beta). To exclude them, keep these constant across the thread:

- the organization and workspace,
- the API key, user or service account,
- for a thread created with a workspace key (legacy), that same key,
- on Claude Platform on AWS, signing credentials for the IAM role or IAM user that created the thread.

The error is a 404 from the Claude API and names no cause.